The `keyword-tracking` skill in the AppFollow AI Toolkit plugin for Claude follows an app's keywords over time. Its first run is a full review that sets a baseline of where the tracked keywords rank. Each later check-in takes two keyword-list reads and compares against the skill's own tracking log. Through the `/keyword-tracking` command, weekly check-ins report what moved, and the user can add or remove tracked keywords.